**Where a `tdst_...` ID goes when listing a destination's workspaces**

An ID of the form `tdst_...` identifies a telemetry destination in the Claude API. To read that destination's workspace list, place the ID in the URL path, as the shell variable does here:

```bash
curl https://api.anthropic.com/v1/organizations/telemetry_destinations/$DESTINATION_ID/workspaces \
    -H 'anthropic-version: 2026-10-21' \
    -H "Authorization: Bearer $ANTHROPIC_API_KEY"
```

That segment of the path is the string parameter `destination_id`, and List Telemetry Destination Workspaces has no other path parameter.